Renaming a vault credential and tagging it as production takes one shell command against the Claude API. The JSON body holds `display_name` and `metadata`, and the headers carry the content type, API version, beta name and API key:

```bash
curl https://api.anthropic.com/v1/vaults/$VAULT_ID/credentials/$CREDENTIAL_ID \
    -H 'Content-Type: application/json' \
    -H 'anthropic-version: 2026-10-21' \
    -H 'anthropic-beta: managed-agents-2026-04-01' \
    -H "Authorization: Bearer $ANTHROPIC_API_KEY" \
    -d '{"display_name": "Example credential", "metadata": {"environment": "production"}}'
```

A request may also add `anthropic-workspace-id`, which is optional. The command calls the beta Update a Credential endpoint.